**Organizing many Claude Code sessions in the VS Code sidebar**

A VS Code user with a long list of Claude Code sessions can sort them in the sidebar and move more than one in a single step by using Shift-click or Cmd/Ctrl-click. Creating, renaming and deleting are done with a right-click. The feature is called session groups, and it arrived in version 2.1.229 (August 12, 2026).